**How do I get a typed object back from Claude in Ruby instead of calling JSON.parse myself?**

Use JSON outputs, the structured outputs feature of the Claude API that makes a response follow a schema. In the Ruby SDK, you define a class that extends `Anthropic::BaseModel`, declare its fields with `required`, and pass the class as `output_config: { format: ... }`:

```ruby
client = Anthropic::Client.new

class ContactInfo < Anthropic::BaseModel
  required :name, String
  required :demo_requested, Anthropic::Boolean
end

message = client.messages.create(
  model: Anthropic::Model::CLAUDE_OPUS_5_6,
  max_tokens: 1024,
  messages: [{
    role: "user",
    content: "Extract the key information: John Smith wants to schedule a demo."
  }],
  output_config: { format: ContactInfo }
)

contact = message.parsed_output
```

The SDK builds a JSON schema from the class and transforms it for you. The parsed result lands in `message.parsed_output` as a typed Ruby object. Boolean fields are declared with `Anthropic::Boolean`.